A research-news site summarizes articles with `claude-fable-5-2`. Its live requests name a backup model for declined articles, and these work well. The developer then copies the same request parameters into an overnight bulk job on the Batches API, and the job is rejected.

The cause is `fallbacks`, the beta server-side parameter that makes the Claude API re-run a refused request on a fallback model inside the same call. The Batches API rejects this parameter, so batch requests cannot use server-side refusal fallbacks, and the developer has to remove it from them. Fallbacks are opt-in, so a refused request without them simply stops. Articles that need the rescue can go through a regular call in the Python SDK:

```python
response = client.beta.messages.create(
    model="claude-fable-5-2",
    max_tokens=16000,
    betas=["server-side-fallback-2026-07-01"],
    fallbacks=[{"model": "claude-opus-4-8"}],
    messages=[{"role": "user", "content": "Summarize this article: ..."}],
)
```